**Why an exported variable is missing in plugin eval setup**

If a variable exported in your shell comes up empty while a Claude Code plugin eval workspace is being seeded, that is expected. Only `PATH` carries over from the shell. `HOME` is replaced with the run's temporary home directory, `TMPDIR` is set, and a few constants like `TERM=dumb` are added. Even the case's own `EVAL_*` variables stay out. This fixed environment, along with an empty workspace as the starting point, is what `claude plugin eval` (v2.1.269 or later) gives the scaffold script named in `context.scaffold_script`.